**Retrospective: same price per token, more tokens per image after moving to Claude Opus 4.7**

*Background.* Our product-catalog service sends photos of shelf labels to the Claude API. We changed it from Claude Opus 4.6 to Claude Opus 4.7, which launched on April 16, 2026, for complex reasoning and agentic coding as Anthropic's most capable model at the time.

*What we assumed.* Claude Opus 4.7 was priced at $5 / $25 USD per MTok (million tokens), identical to Claude Opus 4.6. We read the matching price as a sign that nothing else in our forecast needed to change.

*What we missed.* Two parts of the April 16, 2026 release mattered to us.

1. Claude Opus 4.7 shipped with an updated tokenizer and with API breaking changes relative to Claude Opus 4.6. Anthropic pointed developers to its migration guides before upgrading, and we had only edited the model name.
2. Claude Opus 4.7 accepted images of up to 2,576 pixels on the long edge, where the earlier maximum was 1,568. The increase was meant to improve computer use, screenshot understanding, and document analysis. It applied automatically, with no beta header, so our large photos were affected even though we never opted in. Images might use up to approximately 3x more image tokens than on prior models.

*Actions.*

- Read the migration guides and retest every request against Claude Opus 4.7.
- Rebuild the forecast from token counts measured on Claude Opus 4.7, with roughly 3x as the upper estimate for image tokens.
- Ask an administrator to fetch our configured limits through the Rate Limits API. Released on April 24, 2026, it let administrators programmatically query the rate limits set for their organization and workspaces, which gives us real numbers to compare with the new forecast.